Halfway through auditing a product catalogue, an online shop owner's agent went quiet. The work is unfinished, and he remembers setting a spending limit on the run.

When a Claude Managed Agents session reaches its budget, it idles with `stop_reason: budget_reached`, and it can be resumed. He has two options, both sent to the same endpoint:

```
POST /v1/sessions/$SESSION_ID
```

The first is to raise the cap by sending a higher `max_list_cost`. Its `amount` is whole US cents as a string, so `"200"` is $2.00 and `"500"` is $5.00. The second is to remove the budget entirely:

```json
{"budget": null}
```

Removal is a one-way change, so the cap cannot be put back on that session. If he still wants a ceiling on the remaining audit, raising the amount is the option that keeps one.